# Worked example: updating a plaintiff-side chronology in `--matter` mode

Consider a hypothetical in-house litigation counsel whose company is the plaintiff in a dispute. The matter has been through intake under the slug `supply-dispute`, and a chronology was built for it earlier. She uses the chronology skill from the litigation-legal plugin in Anthropic's anthropics/claude-for-legal repository to refresh it:

```
/chronology supply-dispute --format=working
```

**Loading.** The skill has Claude open `~/.claude/plugins/config/claude-for-legal/litigation-legal/matters/supply-dispute/matter.md` for the theory, pivot fact and key facts. It also opens the plugin's `CLAUDE.md`, which holds the document storage sources and the default matter folder pattern.

**Gathering.** In-house counsel default to `--matter` mode, which looks at what happened across the whole dispute and tags it for advocacy use. It draws on whichever stores her `## Landscape` section declares; Google Drive, SharePoint, Gmail, iManage and a CLM are the examples the skill gives. The decisions, holds and reserve memos recorded in `history.md` form an internal log, and they are deliberately left out of the chronology.

**Tagging.** The plaintiff framing applies. Suppose a dated letter establishes notice. It earns a 🔴, since that tag covers events establishing liability, causation, damages or notice, as well as events that close gaps the defense will try to open or that start limitations clocks in the plaintiff's favor. A supportive email that is subject to impeachment takes a 🟡, and background context takes a ⚪.

**Writing and review.** The chronology is written to `chronology.md` in the same matter folder; a format flag can direct it to a variant instead. Because a prior version exists, the version number increments and she is shown a summary of the differences. The last step before finalizing is the skill's prompt: "Here's what I built. Scan the 🔴 entries — anything I miscalled?"